The **Unified HIPAA configuration** row tells an Owner whether a Claude Enterprise organization has the unified HIPAA configuration, the setting for organizations that handle PHI under a Business Associate Agreement with Anthropic. It appears at **Organization settings > Data and privacy** (https://claude.ai/admin-settings/data-privacy-controls), below the **HIPAA configuration** row. When the row shows a check mark and has no button, the unified configuration is applied. This matters before turning on Claude Code cloud sessions, cloud scheduled tasks, or Remote Control.